**Q: Our CI eval has been green for months, but users say the Claude app's answers are getting worse. How can both be true?**

That pattern is drift, a slow loss of accuracy as real inputs change. Your full eval suite only knows the inputs you had when you built it. If a new client starts sending documents in a format none of your cases covers, CI stays green as the answers get worse. The remedy is to grade a small sample of live traffic, the real requests your app handles, every night. Pick out between 1 and 5% of it. Treat that range as a starting point to tune for your own traffic.